**Progress notes that arrive late or not at all**

On Idris's code-review dashboard, a status line shows what each helper agent is doing. After an upgrade, the line sometimes stays unchanged for minutes, and a few helpers finish without a fresh update. His watchdog flags these as hung.

The cause may be a change in version 0.3.318 of the Claude Agent SDK for TypeScript to `agentProgressSummaries`, the option for subagent progress summaries. While a subagent waits for a response on a likely-cold prompt cache, a summary can wait up to 5 minutes. If the subagent ends first, that summary is not sent.

Idris should not read a missing summary as a hang, and his dashboard should close a row when the subagent ends instead of waiting for a summary. To turn summaries off even when `agentProgressSummaries` is `true`, he can set `CLAUDE_CODE_DISABLE_AGENT_PROGRESS_SUMMARIES` to `1`, available since 0.3.318.